Setting a limit on tokens, calls or seconds for a Claude API task follows a sequence. First, count how many recorded tasks the limit would have ended, and how many of those were answered right. Place the limit above what healthy tasks need. Then check it on the eval, the application's quality test set, for two reasons: pressure to finish can cost quality, and a stop (an enforced limit) that fires costs an answer.